**All the 400s are fixed and our app runs on Claude Fable 5.2. Can I close the migration ticket?**

Two checks remain in a move from Claude Fable 5.1. First, re-run your effort sweep, meaning a comparison of effort levels on your own evals, and re-baseline cost and latency. Prices changed ($8 input and $40 output per million tokens, down from $10 and $50), and so did some behavior.

Second, review what you carried over: system prompts, skills and other instructions designed for earlier models. A line like "answer directly without deliberating" is one example. Claude Fable 5.1 usually follows it, but in Anthropic's testing it didn't stop Claude Fable 5.2 from thinking at `medium` effort and above, so remove it and lower effort.